**Q: I take it `AnalyticsConnectorChatMetrics` rolls up a connector's usage across Claude.ai, Claude Code and Cowork?**

No, that object covers Claude.ai only. The Claude platform's organization Analytics API defines a separate object for each of those products, and each gives activity metrics for a single connector on a given day. `AnalyticsConnectorChatMetrics` is for Claude.ai activity, `AnalyticsConnectorClaudeCodeMetrics` is for Claude Code activity, and `AnalyticsConnectorCoworkMetrics` is for Cowork activity. To compare how one connector was used in Claude Code and in Cowork on the same day, you would look at the Claude Code object and the Cowork object, not the Chat one.